# Which approach fits? Guidance from the Claude Cookbook's July 2024 RAG evaluation

The evaluation set in the Claude Cookbook's retrieval augmented generation (RAG) guide, published July 2, 2024, asks questions about the Claude documentation of that time. Its recorded run had Claude 3.5 Sonnet grade Claude 3 Haiku's answers against reference answers. Several of those answers serve as dated guidance for common choices.

**You want a quick start with Claude for Sheets.** The reference answer's route was to make a copy of the provided Claude for Sheets template workbook.

**Claude misreads your instructions.** Add examples to the prompt. The reference answer gives reduced misinterpretation, and more accurate outputs as a result, as a key benefit of examples.

**Claude routes ordinary support tickets well but stumbles on unusual ones.** Make the examples edge cases. An answer graded correct listed implicit requests, emotional prioritization, intent versus routing, and issue prioritization as the kinds to show, and said that such examples improve Claude's ticket routing. This applies the previous advice to one task.

**You are comparing Claude 3 Haiku with Claude Instant 1.2.** Both are older models, and the comparison is a record of July 2024. The reference answer favored Claude 3 Haiku on each count it listed:

| Aspect | Claude 3 Haiku relative to Claude Instant 1.2 |
|---|---|
| Speed | Faster |
| Performance | More performant |
| Intelligence | More intelligent |
| Images | Had vision capabilities |
| Training data | More up to date |

A generated answer that implied Claude Instant 1.2 was the faster model was graded incorrect. The comparison covers only those two models and says nothing about later ones.